`oauth`, `zoom-rest-api` and `webhooks` are the three skills of the partner-built Zoom plugin (in Anthropic's knowledge-work-plugins repository) that its guide "Building a SaaS App with Zoom OAuth Integration" draws on. The primary one is `oauth`, which covers the User OAuth authorization flow, token management and PKCE. `zoom-rest-api` supplies the meeting and user API endpoints, and `webhooks` covers deauthorization notifications. Only the first two, `oauth` and `zoom-rest-api`, appear under the guide's required skills.